**An `agent.custom_tool_use` event just showed up while my workflow run was going. Which of its fields do I actually need?**

Four of them matter when following dynamic workflow runs in Claude Managed Agents (beta). `name` says which of your tools to run, and `input` holds its arguments. `id` identifies this call, and you return it as `custom_tool_use_id` in the `user.custom_tool_result` event. `evaluated_permission` decides whether to proceed, since the loop runs the tool only when the value is `"allow"`. In Python a guard expresses that:

```python
case "agent.custom_tool_use" if event.evaluated_permission == "allow":
    result = call_tool(event.name, event.input)
```

You write `call_tool` yourself. A call whose permission is `ask` is paused for confirmation and needs its own branch, or it waits indefinitely.